"Knowledge graph construction with Claude" is a March 2026 recipe from Anthropic in the Claude Cookbook, tagged RAG & Retrieval and Tools. It builds knowledge graphs from unstructured text. Claude is used for four tasks along the way: entity extraction, relation mining, deduplication, and multi-hop graph querying, where a query follows more than one link in the graph.